**Claude Approvals and pull requests from people without write access**

Claude Approvals, which adds an approval check to GitHub pull requests, applies one requirement to two cases: a pull request from a fork, and a pull request that a person without write access opened. In the second case, as in the first, the **Claude Approvals** check can pass only after a maintainer other than the opener approves. A maintainer is someone with write access. The requirement applies outside observe mode, and only if a rule in the repository's policy file covers a changed file.